Plugin marketplace credential helpers, which provide the credentials for authenticating to a marketplace, gained wider support on third-party (3P) deployments in Claude Desktop v1.37937.0 (2026-08-25). The release added support for helpers that return a username or `authtype=Bearer`. As a result, marketplaces hosted on Bitbucket Data Center or behind GitLab deploy tokens became able to authenticate.